Whether a given feature may carry protected health information (PHI) takes two checks on Claude Platform on AWS or Claude Models on Google Cloud (Anthropic managed): the feature has to be an eligible one, and that platform has to support it. On the first-party Claude API (`api.anthropic.com`), the check is whether the feature eligibility table lists the feature as eligible. Features that pass fall within Anthropic's HIPAA readiness arrangement, which also requires a signed Business Associate Agreement (BAA) and a HIPAA-enabled organization.